Dmitri enabled faster responses once at the beginning of his Claude Code session, as advised, and left the setting alone. Reviewing usage later, he finds uncached reads around the time he hit a rate limit.

Fast mode and standard speed keep separate prompt caches, which hold the conversation content that the API has already processed. After the first activation, each later toggle reads uncached whatever the destination speed doesn't have cached.

Dmitri didn't toggle anything himself, but speed changes that Claude Code makes on its own count as toggles too. The fallback to standard speed after a rate limit is one, and the later return to fast mode is another. At each of those moments, the request had to process any part of his conversation missing from the cache of the speed it moved to.